# Reading a Claude API agent configuration, line by line

The request fragment below sets two model parameters that shape how an agent behaves over a run. It is written in language-neutral notation, and you should confirm that your chosen model supports both parameters.

```
thinking: {type: "adaptive"}
output_config: {effort: "medium"}
```

## Line one: adaptive thinking

This line is for developers who want Claude to control when it thinks and how much. It has two consequences.

No number appears in the setting, because adaptive thinking has no token budget to tune. The depth of thinking is determined by Claude, request by request.

The other consequence concerns agent loops, in which Claude calls a tool, receives the result and goes on to further calls. Adaptive thinking automatically interleaves thinking between those calls. An agent that fetches a log file and then runs a test can think in the gap between the two steps.

## Line two: effort

Effort adjusts the tradeoff between thoroughness and token efficiency. The value shown, `medium`, is often a favorable balance of the two. Lowering effort changes the look of a run in three ways:

1. Tool calls become fewer and more consolidated.
2. Claude writes less preamble.
3. Confirmations become terser.

## Which line to edit

A developer who wants to hand thinking decisions to Claude needs the first line. A developer whose agent spends more tokens than the task justifies, or who wants more thorough work and accepts the tokens it takes, changes the value in the second.